**Q: I'm new to Cowork in Claude Desktop. How do I check how close I am to my plan limits in the middle of a task? Do I just ask Claude?**

You don't need to ask Claude. Type one of these commands in the Cowork task:

```
/usage
/cost
```

Claude Desktop v1.24012.0 (2026-07-21) added both commands to Cowork tasks. They bring up an inline card that shows your plan limits and the usage of the current session. Nothing is sent to the model when the card is shown, so the command is not a message that Claude reads and answers.